A guarantee that a file is deleted is not something that an expiry time provides on the Claude Files API. Expiring and being guaranteed deleted are separate things: an expired file makes any message referencing it fail, yet expiry is not a control for guaranteed deletion. Developers should keep this limit in mind before relying on the `expires_in_seconds` upload parameter for data handling.